Supporting RAG (retrieval-augmented generation) is what explains the choice of Python for prompts in the claude-cookbooks classification evaluation from Anthropic. Although Promptfoo accepts prompts in many formats, prompt functions written in Python let the evaluation reuse an existing class that RAG depends on. The class in question is VectorDB, and its definition is in the file `vectordb.py`.